**`agent` key in Claude Code settings: which values, which files, and can I override it once?**

The value is a string that names either a built-in agent or a custom one. Claude Code then runs the main thread as that subagent, with its system prompt, tool restrictions and model.

```json
{
  "agent": "code-reviewer"
}
```

Any settings file accepts the key: user (`~/.claude/settings.json`), project (`.claude/settings.json`), local (`.claude/settings.local.json`) or managed settings from your organization. By default it is unset.

For a one-time override, start Claude Code with the `--agent` flag. The flag takes precedence over the `agent` key for that session only.